**Declining the prompt closed the program**

A backend developer starts Claude Code in a terminal using an API key. A dialog asks him to approve settings from his organization. He is busy, rejects it, and the program quits.

He met the security approval dialog for server-managed settings, which Claude for Teams and Claude for Enterprise organizations use to configure Claude Code centrally. Claude Code v2.1.315 or later can skip the dialog for a saved Team or Enterprise claude.ai login under certain conditions. Other interactive sessions that can show it ask first, before applying any setting that needs approval. That group includes sessions fetching the settings with an API key, with the `CLAUDE_CODE_OAUTH_TOKEN` variable, or through a Claude apps gateway sign-in.

Rejecting makes Claude Code exit rather than continue. To work in that session, he has to start again and approve the settings.